A paralegal who has just joined a boutique employment practice opens a client folder and wonders what she should expect to find in its main file. In the employment-legal plugin of Anthropic's claude-for-legal repository, that file is `matter.md`, and the matter-workspace skill supplies its template. At the top sits a work-product header, taken from the plugin configuration, which differs by role. Below the title come four fields:

```markdown
**Slug:** [slug]
**Opened:** [YYYY-MM-DD]
**Status:** active
**Confidentiality:** [standard / heightened / clean-team]
```

Six sections follow in order: Parties (client and counterparty), Matter type, Key facts, Matter-specific overrides, Related matters, and Notes on confidentiality. Key facts runs 2–5 sentences covering what the matter is about, who the stakeholders are, what is at stake, and what makes it different from the default playbook.